Budgeting hardware for an auction house's cataloguing agent, an engineer learns that twenty simultaneous jobs all read one set of house-style notes, and that two of them clash on the same disk. She pencils in twenty machines.

One host can be enough. In Claude Managed Agents (beta) self-hosted sandboxes, a memory store is downloaded to its `mount_path` under `/mnt/memory/`. Two sessions cannot mount the same store on one filesystem at the same time, because both need that same path. The requirement is a separate filesystem per session, not a separate machine.

Running one sandbox per session gives each session its own filesystem automatically, and a single host can run many such sandboxes. Each sandbox image needs a writable `/mnt/memory`. Bind-mounting the memory directories to the host is unnecessary, since the store holds the lasting copy of every memory.